**HTTP 400 when archiving a Claude API service account**

A non-archived federation rule that still points at a service account blocks that account's archival, and the Claude API answers the attempt with HTTP 400. Even one such live rule is enough to cause the rejection. To proceed, each remaining rule has to be either archived or retargeted to a different service account before the request is sent again. The check is part of the Archive Service Account endpoint, which takes a POST at `/v1/organizations/service_accounts/{service_account_id}/archive`.